# How to roll back a Claude apps gateway

The Claude apps gateway is the container you run so that developers using the Claude Code CLI sign in through your identity provider and reach your model upstreams. It reads `gateway.yaml` at boot and stores its state in PostgreSQL. Replicas are stateless, so replacing them with a rolling restart loses no gateway state.

The schema needs no manual reversal. A newer binary migrates the database when it boots, and an older binary ignores any migration it doesn't know. The configuration file is where a rollback needs work.

1. **List the keys that later releases added.** Compare `gateway.yaml` with what the older version supports. A key the older binary predates can stop it from booting.
2. **Remove those keys, with one exception.** A policy's `code` key is changed back to `cli`, not deleted.
3. **Check any upstream that has a `groups` key.** Removing only that key leaves the upstream open to every developer, so that one deletion isn't a safe rollback edit.
4. **Handle `admin.billing_group_tag` in two stages if the target is earlier than v2.1.327.** Remove the key and redeploy. Then wait until `session.ttl_hours` has passed before you roll back. If you skip the wait, requests that still send a group can fail with a `400` until the developer's sign-in renews or they run `/login`.
5. **Deploy the older binary.** Point your image at the prior version and perform a rolling restart.